# Code review: Claude Code exports in a `~/.bashrc`

```bash
export DEBUG="express:*"                        # debug logs for Claude Code
export DISABLE_AUTOUPDATER=1                    # block all updates
export DISABLE_COMPACT=1                        # we'll run /compact by hand
export CLAUDE_SUBAGENT_BG_SHELL_MAX_MS=7200000  # longer subagent shell jobs
export CLAUDE_REMOTE_CONTROL_SESSION_NAME_PREFIX="build"
```

**`DEBUG`.** This value doesn't enable Claude Code's debug mode, which responds only to `1`, `true`, `yes` or `on`. Namespace patterns meant for other tools are ignored. Use `DEBUG=1` or launch with `--debug`, then read `~/.claude/debug/<session-id>.txt` or the path set in `CLAUDE_CODE_DEBUG_LOGS_DIR`.

**`DISABLE_AUTOUPDATER`.** The comment overstates the effect. Background updates stop, but `claude update` still runs manually. `DISABLE_UPDATES` is the variable that blocks both.

**`DISABLE_COMPACT`.** The line contradicts its comment, because it removes all compaction, including `/compact` and the rewind menu's summarize options. Replace it with `DISABLE_AUTO_COMPACT=1`, which stops automatic and idle compaction but keeps `/compact`. That variable takes priority over the `autoCompactEnabled` setting.

**`CLAUDE_SUBAGENT_BG_SHELL_MAX_MS`.** Delete it. Claude Code removed the variable in v2.1.260, and it is now a no-op. Before that it limited, in milliseconds, how long a background shell command started by a subagent could run, with 60 minutes as the default.

**`CLAUDE_REMOTE_CONTROL_SESSION_NAME_PREFIX`.** This line is correct. Auto-generated Remote Control session names normally begin with the machine's hostname, as in `myhost-graceful-unicorn`, and they will now begin with `build`. The prefix applies only when no explicit name is provided. For a single invocation, the `--remote-control-session-name-prefix` flag sets the same value.